**Showing context window usage in the Claude Code status line**

Displaying how full the context window is became easier for status line authors on January 13, 2026. Claude Code 2.1.6 added two percentage fields to the input that the status line receives. The share already consumed was given in `context_window.used_percentage`, and the share still left was given in `context_window.remaining_percentage`.